**Annotated setup file: a shared Claude client for Node.js 22**

This module creates one Anthropic TypeScript SDK client with debug logging through pino and a local proxy.

```bash
npm install @anthropic-ai/sdk pino undici@7
```

```typescript
import pino from "pino";
import * as undici from "undici";

const logger = pino({ level: "debug" }); // (1)
const proxyAgent = new undici.ProxyAgent("http://localhost:8888"); // (3)

const client = new Anthropic({
  logger: logger.child({ name: "Anthropic" }),
  logLevel: "debug", // (2)
  fetchOptions: { dispatcher: proxyAgent }
});
```

**(1) Pino's level.** Left alone, pino runs at `"info"` and hides debug messages. Raising it to `"debug"` lets through everything that the SDK sends.

**(2) The SDK's level.** Supplying a custom logger doesn't switch off `logLevel`. That option still decides which messages are passed on, and the logger's level can only narrow the output further. Both values are `"debug"` here so that every SDK message gets printed.

**(3) The proxy agent.** On Node.js the proxy is an `undici` `ProxyAgent` passed as `dispatcher`. The install command pins version 7 because `ProxyAgent` from `undici` 8 doesn't work with the built-in `fetch` on Node.js 22 and 24, and the SDK uses that built-in function.

Two things are absent from the file on purpose.

No `fetch` is supplied. By default the SDK requires a global `fetch` function, and this setup relies on the built-in one. A project that wants another implementation can assign it with `globalThis.fetch = fetch` or pass it as `new Anthropic({ fetch })`.

No tracing code appears either. When the application registers an OpenTelemetry tracer provider, the SDK emits one span per request that it sends, and those spans can go to an observability platform.